"Both accounts are ours, so it's all one company," says the product owner of a hotel group's guest-survey agent. The group has one Claude organization for its city hotels and another for its resorts, and a sandbox script in the city agent uses the resort key.

Common ownership doesn't merge them. In Claude Managed Agents (beta), the Claude API restrictions on cloud sandboxes with `limited` networking define "another organization" as any Claude organization besides the one running the session, including a second one the company owns. Calls such as reading a session fail with that key.

Trusted organizations are the exception: their API keys and access tokens don't count as another organization's, except when the call triggers a Claude Code routine. The developer should first move the affected calls out of the sandbox, and consider trust only if one can't move.